**New admin here. Before I change any network settings, does Claude Tag start out with the whole internet open, or with nothing?**

Neither. Claude Tag, Claude working in your team's Slack channels, runs channel tasks in sandboxes, and its environment layer starts at the network level called Trusted access. That level covers a documented set of package registries and developer hosts.

Hosts outside that set have to be allowed in some other way. In an Anthropic-hosted environment, Agent Proxy, the network boundary, blocks any request that matches no connection rule, no domain entry and no environment setting. A more permissive level is possible through an organization-shared environment, such as one set to Full access, which allows any domain.